**Native TCP, raw TLS tunnels and failed pushes under OpenShell**

When pushing with `git` fails inside an OpenShell sandbox, GitHub REST API access is not the path involved; the push is its own L4 or protocol-specific path and gets its own proposal. Tasks that need native TCP or a raw TLS tunnel are handled differently again: an administrator has to be asked to add the access explicitly, and the agent leaves `protocol: tcp` and `tls: skip` out of its proposals. Both instructions appear in NVIDIA OpenShell's v0.1.2 policy advisor guide.